# Worked example: computing a StockPilot eval score

The StockPilot workshop (Code with Claude 2026, W5, in `anthropics/cwc-workshops`) grades an inventory agent on 12 tasks, R1–R9 and F1–F3. Each task ends as PASS, PASS-SLOW or FAIL, and the score is:

```
Score = (PASS + ½·PASS-SLOW) / 12
```

A slow pass is worth half of a full pass.

**Step 1: run the baseline.**

```bash
uv run evals --agent before
```

The workshop tells participants to expect F1 and F2 to fail, F3 to come back PASS-SLOW, and R2 usually to fail.

**Step 2: apply the formula.** Suppose the other eight tasks all pass. The numerator is 8 + ½ × 1 = 8.5, and 8.5 / 12 is about 71%, which matches the workshop's measured score for the original agent.

**Step 3: compare with the decomposed agent.** After decomposition the measured score was 92%. By the formula, a numerator of 11 gives 11 / 12, or about 92%.

**Step 4: allow for noise.** The workshop puts LLM variance at ±8 points per run and keeps the ranges in `evals/reference_scores.json`. One full task out of 12 is worth roughly 8.3 points, so a single task flipping between runs is about the size of that variance. The summary line of the eval CLI prints a reference range, which shows whether a given number is normal variance or a real problem.

**Step 5: read the failures.** For any task that fails, the workshop names the Why column as the thing to read.